`ant auth login --admin --profile otel-setup` is the command that an admin runs to sign in to the ant CLI in order to add, change or delete a telemetry destination. Anthropic's Claude changelog gave it on December 16, 2026, in the entry announcing that Console API keys can only view and test those destinations.

```
ant auth login --admin --profile otel-setup
```

The command has to be run as an admin. It is one of three routes for modifying destinations, alongside OpenTelemetry settings in the Console and a service account's `org:admin` token.